**Where in the Update External Storage response do I see which AWS account and bucket it points to?**

Look inside `provider_config`. In Anthropic's sample response for the Claude API's beta Update External Storage endpoint (`POST /v1/organizations/external_storage/{external_storage_id}`), which shows an AWS bucket, that object has four keys:

```json
"provider_config": {
  "account_id": "111122223333",
  "bucket_name": "acme-safety-retention",
  "region": "us-east-1",
  "type": "aws"
}
```

The account is in `account_id`, the bucket in `bucket_name`, and its region, such as `us-east-1`, in `region`. The `type` value `"aws"` marks the provider. The object is nested in the `BetaExternalStorage` object that the endpoint returns.